# Decision guide: what a module's label means in the code-modernization progress pane

The live progress pane of the code-modernization plugin for Claude Code labels modules according to their tests and checks. Use the label to decide what to do.

**The module reads `not verified yet`.** It has been built, but nothing has checked it. The pane shows the verify command, `/code-modernization:modernize-verify`, as the next step, before the next module is started.

**The module reads `changed since verified`.** Its notes or test reports were altered after its check. The pane again puts the verify command next, ahead of any new module.

**The module reads *matches baseline*.** This label belongs to an uplift, the same-stack way of working, where the baseline is what the tests did on the old runtime. Every test that passed there still passes, and none is missing.

**The module reads *worse than baseline*.** It now has more failures than the baseline had. A test that was already failing on the old runtime does not earn this label, so look for new failures.

**You want to know which results the pane used.** It takes a module's tests from the reports the module left, in one of these forms:

- JUnit XML in the usual places
- Visual Studio `.trx`
- `.modernize/test-report.json`

When a test runner leaves no report, the pane relies on a test command that was run in the module's directory during the session. Maven, Gradle, pytest, Jest, dotnet, go, cargo, rspec and phpunit are among the runners covered.